**Can Anthropic tell us whether HIPAA covers our nonprofit?**

*We run a housing program and staff sometimes learn about clients' health conditions. Before rolling out Claude, can I just ask Anthropic if HIPAA applies to us?*

Anthropic can't make that determination for you. Whether HIPAA applies depends on the services your organization provides and who it provides them for. Take the question to your legal counsel or compliance lead, and do it before any client health details go into Claude. The answer matters for your plan: protected health information requires a Business Associate Agreement with Anthropic, available with the HIPAA-ready configuration on Claude Enterprise plans and not on Team. Without that HIPAA-ready version, leave health and disability details out.